**When a malformed setting turns a restriction on**

An administrator may find that Claude Desktop enforces a restriction that the organization's bootstrap server, the endpoint that supplies per-user configuration as JSON, never meant to set. One possible cause is a key whose value has the wrong type. If `isLocalDevMcpEnabled` arrives with a value that isn't valid, the app reads it as `false`. Substituting a restrictive value is one way Claude Desktop handles invalid values in a bootstrap response. Sending `null` or `""` has a different effect: the app treats that key as unset and does not consider it invalid.